**How do I pick between a stored user token and this newer "grant" option when a Claude Managed Agents agent talks to an MCP server?**

Ask whom the agent represents. An assistant that goes through one person's email acts for that person, so you store that user's token in a vault and the agent authenticates with it. An agent that belongs to nobody in particular, such as one triaging every new support ticket, has no single user whose token would fit. That case calls for a workload authorization grant (WAG), which lets the agent reach an OAuth-protected MCP server as itself, with no secret for you to keep. WAG is in beta, your organization must request access, and the MCP server has to support it.